For C# developers who wanted to try structured outputs while the feature was in beta, SDK support first appeared on 2025-11-18. The release that added it was version 10.0.1 of the Anthropic C# SDK, the same one that renamed the package to `Anthropic`. The earlier releases 0.1.0 and 0.2.0 did not list the structured outputs beta among their features.